One reading by the student against dozens by the professor, who already knows what to ask: that gap is the reason the cold-call-prep skill gives for its existence. It argues that performance in a cold-call, where a professor questions a student in class on an assigned case, depends on preparation. The skill, found in the Law Student plugin in Anthropic's GitHub repository anthropics/claude-for-legal, does not claim to stand in for the reading and presents itself as a check that the student really did it.